A Max 20x subscriber who won Anthropic's referral drawing did not get Claude for free; staying at the 20x usage level still cost $100 per month during the prize period. For a Max 5x subscriber, the four months cost nothing. Both outcomes came from one $100 off coupon, which ran for four months and started with the month following the winner's current one. That coupon was the reward for existing Max plan users in the Claude 4 Invite Contest.